If your worker writes tool outputs or conversation text to a log file, that file lives in your environment and Anthropic cannot see that it was written. How long it is kept, what gets redacted and when it is deleted are all for you to handle under your own policies. In the shared responsibility model for self-hosted Claude Managed Agents sandboxes (beta), this duty is named log retention and session content.